# Get Project Tag Key and archived keys

Get Project Tag Key, the Claude API endpoint at `GET /v1/organizations/apps/project_tag_keys/{project_tag_key_id}`, returns the requested tag key regardless of its archive status. An archived tag key can be fetched through the same route as one that has not been archived. A tag key here is one that the organization defined in claude.ai. The endpoint is part of the Admin API for project tags, currently in beta for eligible Claude Enterprise organizations, and its example response includes an `archived_at` timestamp field.